After one team's trial of an AI video tool, an IT administrator at a retail chain is asked to extend it to every department. She needs to know how staff will sign in, who controls the settings, where the logos live and how usage is shared.

The tool is OpenArt, an AI video agent platform powered by Claude. For rollout across a company, its Claude Marketplace listing says an organization can manage brand assets, SSO (single sign-on), admin controls and shared credits in one place. Those four items line up with her questions: SSO for signing in, admin controls for settings, brand assets for the logos and shared credits for usage. Hands-on support from OpenArt's creative studio is also offered, and it is optional.